**Timeline: Claude's Integrations, Research and web search, through June 3, 2025**

**The November before May 2025.** Anthropic launched the Model Context Protocol (MCP), an open standard for connecting AI apps to tools and data. From then until Integrations arrived, MCP support existed only in Claude Desktop, through local servers.

**Shortly before May 1, 2025.** Claude's Research capability launched. At that stage it supported web search and Google Workspace as the places Claude could search.

**May 1, 2025.** Anthropic made three announcements together:

- Integrations, a new way to connect apps and tools to Claude.
- An advanced mode of Research. Because Integrations now existed, Research was expanded so that Claude could also search any application the user connects, in addition to the web and Google Workspace.
- Global availability of web search for all Claude users on paid plans.

On that date Integrations and advanced Research were released in beta on the Max, Team and Enterprise plans. Pro was not yet included, and Anthropic said both features would soon be available there. Web search, for its part, became globally available on all Claude.ai paid plans.

**June 3, 2025.** Anthropic published an update expanding availability. Integrations and Research became available on five plans: Pro, Max, Ultra, Team and Enterprise. Web search was extended from paid plans to all Claude plans, again globally.